Tomás writes a nightly job that summarizes open TODOs in three repositories. He starts the script from his home folder, and his workaround so far has been to change folders in a shell wrapper before each run.

The Claude Agent SDK has an option for this: `cwd` chooses the directory where the session runs. It has the same name in TypeScript and Python, and it defaults to the working directory of the calling process, which explains why his launch folder mattered. He can set it directly:

```python
options = ClaudeAgentOptions(
    model="claude-sonnet-5",
    cwd="/path/to/repo",
)
```

To run in a different directory, he starts another session with that `cwd`. His job therefore makes three `query()` calls, one for each repository, each with its own path.